**Briefing: the Code with Claude session on picking the right model**

Anthropic's Code with Claude includes a session on picking the right model. It is listed on claude.com at `https://claude.com/code-with-claude/session/tyo-picking-the-right-model`, where Anthropic describes it in one sentence: "Hands-on techniques for testing and comparing models against your use case, so you can make a confident call each time a new release ships."

That description settles four things about the session.

- **Format.** The techniques are hands-on.
- **Activities.** Two are named: testing models and comparing models.
- **Yardstick.** Models are tested and compared against the developer's own use case, meaning the particular job for which the developer needs a model.
- **Goal.** The stated aim is a confident call about which model to pick, and that call is meant to be made each time a new release ships.

The last point makes model choice a repeated decision in Anthropic's framing. The session's techniques are intended for use again at every new model release, with the developer's use case as the measure on each occasion.